An insurance firm's platform team is moving its agent integration onto AWS. Lucía has the old script that posted to `api.anthropic.com` and needs the address that replaces it, ideally one she can template for each region.

On Claude Platform on AWS, the beta Claude Managed Agents Send Events endpoint, which delivers events such as user messages to a session, has its own hostname. The AWS region is part of that hostname, between `aws-external-anthropic` and `api.aws`:

```
https://aws-external-anthropic.$AWS_REGION.api.aws/v1/sessions/$SESSION_ID/events
```

The path after the host is the same `/v1/sessions/{session_id}/events` used on the Claude API, and the method is still POST. Lucía sets `AWS_REGION` and `SESSION_ID` in her deployment environment and the URL assembles itself. The AWS example also changes authentication to SigV4 signing and adds an `anthropic-workspace-id` header.